Knowing whether a fallback model served a Claude API turn takes more than scanning content for `fallback` blocks, since sticky turns have none. With the beta `fallbacks` parameter for server-side refusal fallback, two conditions must hold together. The final `stop_reason` is not `"refusal"`, because a fallback model may refuse too, and the usage data shows that a fallback ran. Then `response.model` names the serving model. The usage evidence is an entry in `response.usage.iterations` of type `fallback_message`, tested here with the TypeScript SDK.

```typescript
const iterations = response.usage.iterations ?? [];
const servedByFallback =
  response.stop_reason !== "refusal" &&
  iterations.some((entry) => entry.type === "fallback_message");
if (servedByFallback) console.log(response.model);
```